A team without a Slack MCP (Model Context Protocol) server can still receive a digest of launches that need legal attention, because the way tickets are filtered does not depend on how the result is delivered. In that case the digest goes into a file named along the lines of `launch-radar-[date].md`. This fallback is written into launch-watcher, an agent in the product-legal plugin of Anthropic's claude-for-legal repository, whose Slack posting works only where such a server has been configured.